`CLAUDE_STREAM_IDLE_TIMEOUT_MS` sets how many milliseconds Claude Code's event-level and byte-level streaming idle watchdogs wait before closing a stalled connection. An explicitly set value has a minimum of `300000` (5 minutes). Claude Code silently clamps anything lower, to absorb extended thinking pauses and proxy buffering. The byte-level watchdog also caps the value at 30 minutes. For that watchdog, `CLAUDE_BYTE_STREAM_IDLE_TIMEOUT_MS` takes precedence over this variable.

```bash
export CLAUDE_STREAM_IDLE_TIMEOUT_MS="600000"
claude
```